Two AWS-branded options sit side by side in a planning document for a fitness app's workout-plan agent, and the developer has merged them into one row on the assumption that AWS runs both.

They need separate rows. For Claude Managed Agents (beta on each of these platforms), the operator of the service depends on the route:

- **Amazon Bedrock:** AWS operates the service.
- **Claude Platform on AWS:** Anthropic operates the service.
- **Claude Models on Google Cloud (Anthropic managed):** Anthropic operates the service.

The distinction shapes the setup. Through Amazon Bedrock, the agent's built-in tools run in your own AWS account or on your own machine, following AWS's documentation. On the two Anthropic-operated platforms, self-hosted workers use platform credentials rather than an environment key, memory stores work only in cloud environment sessions, and MCP tunnels are unavailable.